The "Delete organization" button in Claude Console starts the process of deleting a Console organization. It is a red button on the Organization page, at platform.claude.com/settings/organization. To use it, an Admin logs in to their Console Admin account, goes to that page and clicks the button. Only Console Admins can request this deletion.